# Incident Review: Side Effects of a Friday Policy Update

**Platform:** Claude Managed Agents on Amazon Bedrock (beta). The scenario is illustrative.

**Goal.** A team wanted a person to approve every tool call from its `deployer` agent. A coordinator (an agent of the `coordinator` multiagent type) lists three agents: `deployer`, `tester` and `reporter`.

**What went wrong**

1. *A disabled tool came back.* The update to `deployer` sent only the toolset's new `{"type": "always_ask"}` policy. Because an update replaces the agent's `tools` (C#, Go: `Tools`), the entry that had disabled one tool was lost. Omitting such an entry can leave the tool enabled.
2. *Coordinator sessions ignored the change.* The coordinator still named the earlier `deployer` version. A policy change reaches a coordinator's new sessions only after the coordinator is updated to name the new version.
3. *The hurried fix moved `tester`.* The engineer resent all three agents, which was correct, since a coordinator update replaces the agent list. The `version` (C#, Go: `Version`) was stripped from the `tester` entry, though. An entry without a version moves to that agent's latest version, which the team had not planned to adopt.
4. *Thursday's sessions kept the old policy.* Updates to an agent's permission policy do not reach sessions that already exist.

**Corrective actions**

- Build each agent update from a fresh read, and include everything in `tools` that should remain.
- When pointing the coordinator at the new `deployer` version, send the complete list and preserve the `version` on `tester` and `reporter`.
- Archive each existing session of `deployer` and of the coordinator, then start new ones.